# Checklist: before moving a skill-based job off your laptop

Use this list when a job that relies on a skill (a `SKILL.md` folder invoked as `/name`) moves from a local Claude Code session to a cloud session, a cloud scheduled task or Cowork.

- [ ] **Locate the skill.** If its only copy is in `~/.claude/skills/`, the job will break in the cloud. A cloud scheduled task starts each run as a fresh cloud session, and Claude Code reports the skill as not found when the task invokes it.
- [ ] **Identify the destination.** Cowork and cloud sessions offer different options.
- [ ] **For Cowork, use the account.** A Cowork session, whether interactive or scheduled, loads the skills enabled for your claude.ai account. Review the list at claude.ai/customize/skills/yours.
- [ ] **Enable before starting.** Cowork syncs account skills at session start, so turn the skill on before the session that needs it begins.
- [ ] **For cloud sessions, pick account or repository.** Instead of enabling the skill for your account, you can commit it to the repository's `.claude/skills/`. Committing also gives the skill to teammates who work in that repository.
- [ ] **In a project, verify thread coverage.** When you rely on a committed skill, check which of the project's cloud threads load it.
- [ ] **Audit plugins.** A plugin enabled only in your user settings doesn't load in cloud sessions, so a skill delivered that way won't be present there.